Claude Code was the number one request that Syracuse University got from its community every single day, according to Jeff Rubin, the university's Senior Vice President and Chief Digital Officer. At the time of Anthropic's customer Q&A with him, Syracuse had just turned Claude Code on for its IT staff as a pilot. Rubin said the uptake had been immediate.